**Q: If I match on `azp` instead of `oid`, will one rule let all our managed identities into the Claude API? And must I pin `tid` to keep other tenants out?**

No on both counts. In an Anthropic federation rule for v2.0 Microsoft Entra ID tokens, `azp` is the calling identity's client ID, and matching it authorizes every workload that shares one app registration. For a managed identity, though, `azp` is unique to that identity, so it is equivalent to `oid`. Matching `oid`, the object ID, authorizes one specific managed identity and is the default for Workload Identity Federation (WIF).

As for `tid`, the tenant ID claim, the issuer URL already pins the tenant. Matching it adds defense in depth. The rule's `audience` must always equal the token's `aud` exactly.